# Questions about "stable" in `ext-auth`, `ext-apps` and `ext-skills`

Before SEP-3392 (Extension Lifecycle, created 2026-09-25), Model Context Protocol extension repositories used the word "stable" without a shared definition. The SEP defined Stable as a stage: a released, maintained extension outside the core specification.

**`ext-skills` published `specification/stable/`. Was it classified as Stable?**

No. There the word referred only to the released revision. The extension was classified as Beta, and its specification was assigned to `specification/beta/`.

**`ext-auth` had a `specification/draft/` directory. Was that a draft of the stable text?**

It was not. The `stable/` and `draft/` directories held two different extensions. The repository continues to host several, and each was classified as Stable. Both sit under `specification/stable/`, and each has its own `draft/` directory, where proposed changes accumulate.

**Did classification rewrite what `ext-apps` and `ext-auth` had already published?**

Their published specifications kept their content. From Final, they follow the Stable revision rules, so their next revision is keyed to the next core protocol revision. Editorial fixes that alter no requirement on any implementation may still be made at any time.

**Why must a Stable extension wait for the core protocol?**

Implementers need known dates on which behavior may change. Each request declares a protocol revision, which gives a change a place to take effect while peers on an earlier revision carry on unaffected.

**Was keying to core revisions a new practice?**

It matched what repositories already did when the SEP was written. `ext-tasks` took schema snapshots by core revision, and `ext-skills` pinned its stable specification to `2026-07-28`.